Six tag tools, named with the verbs apply, approve and abandon, appear in the tool list of one Claude marketplace plugin. Three work at the team level: `applyTeamTagConfig`, `approveTeamTagRevision` and `abandonTeamTagRevision`. The other three are their Space-level counterparts: `applySpaceTagConfig`, `approveSpaceTagRevision` and `abandonSpaceTagRevision`. They belong to Spacefast, the plugin with which users publish and manage their team's Spaces.